Before a product launch, a site reliability engineer wants to push an MCP server gradually from 50 to 500 calls per second and learn where it gets slow, without typing out every intermediate level.

In the MCP Inspector CLI, `--load-ramp <from>:<to>:<sec>` builds a staircase of `sec / --load-step-duration` stages, with levels spaced evenly from `from` to `to`, both included:

```bash
mcp-inspector --cli <server> --method tools/call --tool-name search \
  --tool-arg query=mcp --load --load-ramp 50:500:120 --load-step-duration 10 \
  --load-step-by rate --load-concurrency 200 --load-max-p99 250 --load-stop-on-breach
```

The run climbs from 50/s to 500/s over two minutes in 10-second stairs, over 200 workers, and stops at the first stage whose p99 (99th-percentile latency of successful calls) tops 250 ms. The Inspector uses stairs rather than a continuous ramp so that every level has enough time to be measured and gets its own summary row.